**What the `printf` pipe gives an `ant` command**

`printf '%s' "$body" | ant ...` passes a shell variable to the `ant` CLI as the Claude API request body. It is meant for one situation: a required field of that body holds a secret, such as `auth` on `beta:vaults:credentials create` (vaults are beta). The pipe avoids the temp file that a here-string (`<<<"$body"`) can create. Should `ant` miss the body, the required field is absent, so it stops and sends nothing.

```sh
printf '%s' "$body" | ant beta:vaults:credentials create ...
```